**Q: So here's my situation. My MCP tool asked the client for two pieces of information, and the retry came back with only one of them. I really can't finish without the other. Should I throw an error and let the client sort it out?**

Ask again instead. With Multi Round-Trip Requests (MRTR) in Model Context Protocol specification version 2026-07-28, your server lists what it wants in an `InputRequests` map. When the client fails to send everything requested, and the missing part is necessary to process the request, the server SHOULD respond with a new `InputRequiredResult` requesting that information again rather than returning an error. Servers MAY return an `InputRequiredResult` on multiple attempts at the same request. They MUST NOT assume, however, that the client will supply the input or retry at all.